**We use a sales tool that grow-pipeline doesn't mention. Are we out of luck, or will Claude code something against its API?**

You have a route, but not a hand-built one. The grow-pipeline skill in Anthropic's small-business plugin describes its named connectors as tested paths, not a wall. If you want the flow to use a tool that isn't connected or listed, Claude is told to offer `build-connector`. That skill checks the connector directory first and otherwise connects through Zapier, and it never hand-builds against a raw API. Once the connection exists, your tool joins grow-pipeline like any other optional connector, under the same approval gates.